**Q: Embedding source files for an agent that edits code. Which Voyage AI model?**

Use `voyage-code-4`. It is Voyage AI's latest-generation text embedding model optimized for code retrieval and agentic coding applications. You may also see `voyage-code-3`, which is its previous generation.

Both models have a 32,000-token context length. Both return 1024-dimension vectors by default and also support 256, 512, and 2048 dimensions. With the `voyageai` Python package, which reads your key from the `VOYAGE_API_KEY` environment variable:

```python
import voyageai

vo = voyageai.Client()
snippets = ["def add(a, b): return a + b", "def neg(x): return -x"]
result = vo.embed(snippets, model="voyage-code-4", input_type="document")
print(result.embeddings[0])
```

`result.embeddings` holds one vector per snippet.